An analyst who has spent nights pasting spreadsheet tables into Word asks whether Claude will actually build the file or only outline it. The second assembly principle in Task 5 (Report Assembly) of Anthropic's initiating-coverage skill, in the equity-research plugin of anthropics/financial-services, tells Claude to create the report programmatically with its DOCX and XLSX skills. It says not to manually copy/paste or describe what should be done. The DOCX skill, which works on Word documents, converts the Task 1 research markdown to Word, inserts Task 4 chart images, creates tables, formats text, headers, footers and page numbers, and adds hyperlinks. The XLSX skill, which reads Excel files, extracts tables from the Task 2 financial model, reads the Task 3 valuation tabs and pulls historical financials from Task 1.